Anthropic's Education Report "How people check Claude's work" identified three patterns across interviews with 129 Claude Academy participants about discernment, which concerns the accuracy and relevance of AI output. First, checking Claude's outputs usually meant validating them against external sources. Second, the biggest barrier to discernment was a lack of domain expertise. Third, errors that were caught too late could prompt people to adopt creative new discernment behaviors. These patterns describe this sample of mostly heavy Claude users.